**Q: I hit Reconnect on an MCP server in Claude Code and got told it's blocked by policy. What causes that?**

A setting that restricts MCP (Model Context Protocol) servers blocks that server, so Claude Code refuses to connect it. The message appears when you select **Reconnect** on a server in `/mcp`, or when you turn a disabled server back on there:

```text
MCP server <name> is blocked by enterprise managed policy
```

The blocking setting has to change before the server can connect. It may be a managed setting from your organization, but a `deniedMcpServers` entry in your own user or project settings produces the same text, so check those files first and ask your administrator if they don't explain it.